**Q: Is it true that whoever created an agent can always unpause it? We use the built-in roles on self-hosted Claude Managed Agents.**

No. Under the built-in roles, a pause that belongs to an administrator can be lifted by an administrator and nobody else, so a creator without that role can't remove it.

Two cases catch people out. The server API key counts as an administrator, so a pause sent with that key is an administrator's pause. And ownership can shift: suppose a non-administrator pauses an agent, and an administrator then pauses the same agent. The pause becomes the administrator's, and the person who set the original one can no longer lift it. In either case, ask an administrator to unpause the agent.